**How does a key limited to one linked organization see logins at all, if they're recorded at the parent?**

Through copies. The Compliance API Activity Feed records sign-ins, sign-outs, and certain setting changes once, for the parent organization, and then adds a copy for every linked organization the activity applies to. A key restricted to one organization reads that organization's copies when it queries the feed. Only a fixed set of activity types is copied this way. History has a limit, too: copies are not backfilled, and activities from before December 2026 have none. A single-organization key therefore finds no copy of a parent-level sign-in that happened earlier than that month.